A paralegal reports that an add-on in her Claude Desktop app stopped working. Help desk technician Marcus checks and finds it still on the firm's list of approved add-ons, so he expects it to run.

An allowlist entry does not guarantee that. The Claude Desktop organization option "Block all desktop extensions" blocks every desktop extension, even those on the organization's desktop extension allowlist. To see whether someone chose it, Marcus queries the Claude Compliance API at `GET /v1/compliance/activities` and searches the `updates` array of `ClaudeOrganizationSettingsUpdated` activities for `claude_desktop_extensions_blocked`, which is logged when the option is chosen or cleared:

```json
{
  "type": "claude_desktop_extensions_blocked",
  "current_value": true
}
```

A `current_value` of true means "Block all desktop extensions" is chosen; false or null means it is not. The option also hides the extension directory in members' Claude Desktop apps.